A clinical research associate has a jumbled list of everything that happens to participants, from consent forms to blood draws, and needs an order for it. The clinical-trial-protocol skill in Anthropic's anthropics/healthcare repository sorts the rows of its Schedule of Activities, the procedure-by-visit table in Section 1.3, into ten lettered categories with row counts. A is Administrative (3-5 rows), B Intervention (1-2) and C Concomitant Meds (1 row, continuous). D is Clinical Assessments (5-8), E Laboratory (3-6) and F Imaging/Diagnostics (2-4). G is Efficacy (2-4) and H Safety (2-3). I covers PROs, patient-reported outcomes such as a symptom diary (1-2, if applicable). J is Special Procedures (0-3), including biospecimen collection and pharmacokinetic (PK) sampling. Informed consent falls under A.